**The spinner and shimmering text in Claude Code really distract me. Is there a way to calm the interface down?**

There is. Set `prefersReducedMotion` to `true`, and Claude Code reduces or turns off interface animations such as the spinner, shimmer, and flash effects:

```json
{
  "prefersReducedMotion": true
}
```

The key is a Boolean and can go in any settings file: `~/.claude/settings.json`, `.claude/settings.json`, `.claude/settings.local.json`, or managed settings. Its default is `false`, which is the same as leaving it unset and means Claude Code shows its animations. If you'd rather not edit JSON, open `/config`, where the option appears as **Reduce motion**.